For PowerPoint decks described as consulting-grade, the Claude marketplace carries a plugin that builds them out of a curated library. That library belongs to Slideworks, and the plugin goes by the same name, Slideworks. The quality claim comes from the plugin's marketplace listing, which opens with the words "Build consulting-grade PowerPoint decks from Slideworks' curated library".